A summary notice has vanished, every version of it, from the bucket that a brewery cooperative holds for its Claude-based order desk. The developer wants to know what Anthropic's review role could have erased and how far that power extends.

With Enterprise Frontier Safeguards (EFS) and a customer-held Amazon S3 bucket, permanent deletion through the review role has two limits. The session's source identity, the label for its job, must be `anthropic-efs-review-removal`, and the object must sit under one of three prefixes:

```yaml
- Sid: ReviewRemovalDeletesVersions
  Effect: Allow
  Action: s3:DeleteObjectVersion
  Resource:
    - Fn::Sub: "${RetentionBucket.Arn}/review-cases/*"
    - Fn::Sub: "${RetentionBucket.Arn}/review-summaries/*"
    - Fn::Sub: "${RetentionBucket.Arn}/review-notices/*"
  Condition:
    StringEquals:
      aws:SourceIdentity: anthropic-efs-review-removal
```

Apart from deleting, such a session has one S3 action: `s3:ListBucketVersions` on the same three prefixes. It cannot read the files it removes, and `review-responses/*` is outside its reach.